`await foreach (var m in page.Paginate())` is the loop that visits every model available through the Anthropic C# SDK for the Claude API. It runs on a page object, so the list call has to be awaited first. `Paginate()` carries the iteration across all pages of results. A plain `foreach` over `page.Items` is different: it stops at the models held on that single page.

```csharp
using System;
using Anthropic;

AnthropicClient client = new();

var page = await client.Models.List();
await foreach (var m in page.Paginate())
{
    Console.WriteLine(m);
}
```